**Summarizing a sublease when you know which values matter**

When every document is a sublease agreement, a prompt can name exactly what Claude should extract. Six aspects are worth listing: the parties (sublessor, sublessee, original lessor); the property (address, description, permitted use); term and rent (start date, end date, monthly rent, security deposit); responsibilities (utilities, maintenance, repairs); consent and notices (landlord's consent, notice requirements); and special provisions (furniture, parking, subletting restrictions). The Claude Cookbook summarization guide of August 7, 2024 calls this technique domain-specific guided summarization and implements it in the Python function `guided_sublease_summary`, whose default model is `claude-sonnet-5-5`.